**Runbook entry: `billing_error` and `permission_error` alerts from a Java service**

*Scope.* This entry covers a service that calls the Claude API through the Java SDK and labels its alerts with the API error type, the string that names a failure's category.

*Where the label comes from.* Claude SDK errors for non-2xx responses carry the type string, which lets code classify a failure by name instead of by HTTP status code. In Java the accessor is a method, `.errorType()`. Writing `e.type` as in the Python SDK is the wrong form here.

```java
try {
    // Claude API call
} catch (AnthropicServiceException e) {
    System.err.println("Claude API error type: " + e.errorType());
}
```

`AnthropicServiceException`, in `com.anthropic.errors`, is the Java base class. Clauses for more specific classes such as `RateLimitException` belong above it.

*Alert reads `billing_error`.* The response status was 402. The cause is a billing or payment problem. The error is not retryable, so route it to whoever owns payment for the account and do not resend the request in a loop.

*Alert reads `permission_error`.* The response status was 403. The request is not allowed for the credential that was used. This error is also not retryable. Check which credential the service is sending and what it is permitted to do. Java's typed class for this status is `PermissionDeniedException`.

*Searching logs that record only numbers.* Filter on 402 for `billing_error` and on 403 for `permission_error`. The two statuses are adjacent and easy to swap. A third neighbor, 401, belongs to `authentication_error` and points to an invalid or missing API key.